Organizations that already hold an Anthropic commitment can put it toward an AI enterprise search product sold through the Claude Marketplace. The condition is that the commitment already exists, and the listing words it this way: "If you have an existing Anthropic commitment, you can apply it here." The product to which this applies is Zoom Agentic Search.